`CLAUDE_CODE_PACKAGE_MANAGER_AUTO_UPDATE`, set to `1`, lets Claude Code run your package manager's upgrade command in the background when a new version is available. The variable applies to Homebrew and WinGet installations. With other package managers, Claude Code continues to show the upgrade command without running it. A Homebrew user could enable it in the shell like this:

```bash
export CLAUDE_CODE_PACKAGE_MANAGER_AUTO_UPDATE=1
claude
```